**Q: Does Vertiso Memory train models on what I store? And does my data go anywhere else?**

The maker says it does not train on it. The Vertiso Memory listing in the Claude marketplace states: "Your data is yours. We do not train AI models on your content." Memories do leave the service in one respect: they are sent to third-party LLM (large language model) providers. According to the listing, this happens solely for retrieval and synthesis, and under those providers' standard no-training API terms. The listing also says memories are deletable upon request. These are the maker's stated commitments for Vertiso Memory.